**Rewording the prompt versus turning the level down**

Trying a fifth phrasing of "answer briefly, without reasoning" is the wrong fix when the model is Claude Haiku 5.5, Claude Fable 5.2, or Claude Sonnet 5.5. With adaptive thinking, where Claude chooses its own reasoning length per request, wording is not a dependable way to shrink thinking on those versions. What a developer should change is effort, the calibrated level that influences how much Claude thinks: set it lower. Check answer quality along with latency and output tokens, running the same requests with and without the change.